Can a new system prompt or revised tools ship in the same release as the new model ID? For Messages API code moving to Claude Sonnet 5.6 from Claude Sonnet 5, Sonnet 4.6, Sonnet 4.5, Sonnet 4 or Haiku 4.5, yes. First look at what each conversation contains, though. If one already includes blocks from a model with preserved thinking, the blocks that fail the prefix check, which tests for changes before a returned thinking block, must also be dropped.